A command-line tool for commercial property appraisers is written in Rust, and its author wants a `summarize lease.pdf` command backed by the Claude API. The current plan is to launch a Python script just to get the words out of the PDF.

That detour isn't needed. Anthropic's legal summarization example converts each PDF to text before summarizing it, and it names an extraction library for each language. For Rust, the library is `pdf-extract`.

| Language | PDF library |
| --- | --- |
| Rust | `pdf-extract` |
| Go | `github.com/ledongthuc/pdf` |
| Java | `org.apache.pdfbox:pdfbox` |
| C# | `PdfPig` |
| TypeScript | `pdf-parse` |
| PHP | `smalot/pdfparser` |
| Ruby | `pdf-reader` |
| Python | `pypdf` |

The preparation steps run in this order: extract the PDF's contents as text, remove page numbers and extra whitespace, and then place the cleaned text in the prompt for Claude.